**Which permissions does my Zoom app need for the webinar endpoints?**

The REST API webinars reference in the partner-built Zoom plugin (anthropics/knowledge-work-plugins repository) lists two required scopes, which are the named permissions for these Zoom API calls. The scope `webinar:read` is for viewing webinars, and `webinar:write` is for creating, updating or deleting them. Retrieving a webinar with `GET /webinars/{webinarId}` is a viewing action, while `POST /users/{userId}/webinars`, `PATCH /webinars/{webinarId}` and `DELETE /webinars/{webinarId}` are the create, update and delete actions that `webinar:write` covers.